"Why bother adding a paragraph about the AI? The report is fine as it is." Dev, a market analyst, says this when his manager suggests explaining how Claude contributed to his quarterly pricing review.

The paragraph in question is an AI diligence statement, an account of what AI did, what the author did, and how the result was verified. A good one does four jobs at once. It builds trust with the audience by showing that Dev is thoughtful about how he uses AI. It demonstrates professional judgment, since it documents his verification process. It protects him by creating a clear record of his role in the final output. It also contributes to organizational learning: when AI use is visible, teams can develop shared standards. For Dev, that means recording which summaries Claude drafted and which numbers he checked himself.